Tomás, a systems architect, is choosing how his company's desktop Claude app will reach a model. He sees two AWS-related options and one direct option and assumes that anything with AWS in its name keeps processing entirely at AWS.

That assumption is wrong for Claude Platform on AWS. When Claude Desktop on 3P (Claude Desktop set up with a third-party inference provider) uses it, users' conversations are sent to Anthropic, and Anthropic's Commercial Terms of Service govern them.

The choice depends on the organization's situation:

- If AWS has to be the sole data processor, deploy with Amazon Bedrock.
- If the organization purchases the Claude API straight from Anthropic, use the Claude API deployment.
- If the organization has a Claude Platform on AWS workspace, meaning the Claude API operated by Anthropic and billed through an AWS account, it can connect the app to that workspace.